**Two Claude Code processes writing to one conversation on a remote machine**

A conversation started in a Claude Desktop SSH session can still have a live Claude Code process on the remote machine. Running `claude --resume` for it from a terminal there creates a second process, and the two end up writing into a single conversation, so hold off while the first is alive. When you can't tell whether it is, continue in a copy, bearing in mind that the files remain shared between the two processes. The flag that makes the copy is `--fork-session`:

```bash
claude --resume --fork-session
```